**`--client-id-list` with two app IDs**

`--client-id-list` is the option of `aws iam create-open-id-connect-provider` that lists client IDs on the OIDC provider. In the Bedrock setup for the Claude Office add-in it takes two IDs when one manifest uses the organization's own Entra app and the other uses Anthropic's. Both IDs must also appear in the role's trust policy, as an array serving as the value of the `aud` (audience) condition.

On the OIDC provider:

```bash
--client-id-list "<id1>" "<id2>"
```

As the value of the `aud` condition:

```json
["<id1>", "<id2>"]
```